Before reading what any amendment says, Claude is told to settle the sequence of the documents. Metadata execution dates come first; failing those, the header or recitals may carry a date in wording like "This Amendment, dated as of...". A phrase such as "this Amendment to the Master Services Agreement dated [X]" then helps confirm that the chain holds together. These are the ordering rules of amendment-history, a skill in the commercial-legal plugin of Anthropic's claude-for-legal GitHub repository.